**Request hook (self-hosted Agent Proxy, Claude Code)**

A request hook is one optional executable named `request` that Claude Code's self-hosted Agent Proxy runs before Anthropic checks a request. It can block the request or answer it. The file can be a program, or a script whose interpreter is on the proxy's machine, and it lives in the folder that the `SELF_HOSTED_AGENT_PROXY_HOOKS_DIR` environment variable names. Because there is a single hook, all rules go into that one file, which picks the rules to apply by looking at the request's host.